Two placeholder types exist in the Compliance API's daily Security posture check. Both stand in for something that your stored Activity Feed activities or the endpoint response lack, and both are held separately from stored activities. They differ by key and by decision-table row. A row 10 placeholder is for an attestation in the response with no stored activity, or with only activities older than `attested_at`; its key is the control together with `attested_at`. Placeholders for rows 9, 11, and 15 use the control alone as their key.